**Worked Example: Scoping a Software Add-On with dd-checklist**

Suppose a deal team is looking at a hypothetical SaaS company and uses the dd-checklist skill from the private-equity plugin in Anthropic's anthropics/financial-services repository.

The skill has Claude begin with questions. It asks for the target's name, sector and business model, and the team describes a subscription software business. For deal type, the team picks add-on from a list that also holds platform acquisition, growth equity, recap and carve-out. Deal size and complexity come next, because they determine the depth of diligence. Asked for key concerns, which could be regulatory, environmental or something else, the team names customer concentration. The last question is when the letter of intent (LOI) or close is targeted.

The team's concern has a place in the Commercial workstream, where customer analysis covers concentration, retention and NPS (net promoter score). That workstream also includes market size and growth (TAM/SAM/SOM), competitive positioning and market share, pricing power and contract structure, sales pipeline and backlog, and go-to-market effectiveness.

Since the target is tech-enabled, the IT / Technology workstream applies. Its six items are technology stack and architecture, technical debt assessment, cybersecurity posture, data privacy compliance (GDPR, CCPA, SOC2), product roadmap and R&D spend, and scalability assessment.

The sector then brings automatic additions. For Software/SaaS these are ARR (annual recurring revenue) quality, cohort analysis, hosting costs and SOC2. A different sector would have brought different items:

- Healthcare adds regulatory approvals, reimbursement risk and payor mix.
- Industrial adds equipment condition, environmental remediation and safety record.
- Financial services adds regulatory capital, compliance history and credit quality.
- Consumer adds brand health, channel mix, seasonality and inventory management.